A founder who runs a small logistics startup has just built an agent and wants to see, on one page, what starts it, where it runs and how its work is judged. The `launch-your-agent` skill, a Claude Code skill for building on Claude Managed Agents, generates an overview page for that purpose. The CLAUDE.md project file of the anthropics/launch-your-agent repository decides that this page is describe-only but styled as a live schema. It is a warm-light schematic that reads from trigger to worker-in-environment to output and grading nodes. Two further elements sit with it: a run-log lane and a version rail. The project file explicitly rules out doc cards as the layout, so the founder sees the agent drawn as a flow of connected parts.